**Q: I ran the sideload script for the Claude Office add-in on a Mac and on a Windows PC, and I'd like to verify what it left behind. Where should I look on each?**

Look for a file on the Mac and a registry value on the PC. The sideload scripts in Anthropic's claude-for-msft-365-install plugin register a local manifest differently per platform, naming the entry after the add-in's `<Id>` in both cases.

On macOS, the script installs a `<Id>.manifest.xml` file in each Office app's `Documents/wef` folder.

On Windows, it creates a registry value named by the `<Id>` under this key:

```
HKCU:\SOFTWARE\Microsoft\Office\16.0\Wef\Developer
```